**curl example for listing members' spend limits on Claude Enterprise?**

Send your Admin API key in the `x-api-key` header:

```bash
curl "https://api.anthropic.com/v1/organizations/spend_limits/effective?limit=20" \
  -H "x-api-key: $ANTHROPIC_ADMIN_KEY"
```

This calls the Claude Enterprise Admin API, which is in public beta for organizations on Enterprise plans with usage credits enabled. `$ANTHROPIC_ADMIN_KEY` holds a key created by your organization's Primary Owner with the `read:spend_limits` scope. The request returns up to 20 rows, each showing a current member's effective limit and period-to-date spend, plus a `next_page` cursor for the following page. Omitting the header returns 401, and a key lacking the scope returns 403. Don't share the key publicly or check it into source control.